A skill directory is the folder that holds one skill's `SKILL.md`, and Claude Managed Agents (beta) discovers it in a mounted GitHub repository only when it sits directly under the root `.claude/skills`. The scan reaches one directory level deep.

```
.claude/skills/<skill-name>/SKILL.md        discovered
.claude/skills/SKILL.md                     missed: no skill directory
.claude/skills/tools/code-review/SKILL.md   missed: nested deeper
```

Discovery applies to cloud sandboxes and happens at session start.